**Our Git service listens on 8443. How do I tell self-hosted Claude Managed Agents about the port, and what would a mistake in the host list look like?**

Name the port in the `git.allowed_hostnames` entry, as in `git.example.com:8443`. An entry with a port allows that one port, and an entry without a port allows port 443. As for mistakes, a repository URL on a host that the setting doesn't list gets a `400` from the server. The wording of that error can mislead you: it says the URL must be on `github.com`, and it says so even when your list holds other hosts. When that message appears, compare the URL's host with your entries, since hostnames match exactly.